**Q: Our TypeScript app uses both Prettier and ESLint, and I'm tired of cleaning up style after edits. What would the claude-automation-recommender skill suggest, and how does it know we use those tools?**

The skill, part of the claude-code-setup plugin for Claude Code, detects each tool from its config files and recommends a hook for each. A hook is a command that runs automatically on a Claude Code event.

When `.prettierrc`, `.prettierrc.json` or `prettier.config.js` exists, it recommends a PostToolUse hook on Edit/Write that auto-formats with Prettier, so code stays formatted without anyone thinking about it. When `.eslintrc`, `.eslintrc.json` or `eslint.config.js` exists, it recommends a PostToolUse hook on Edit/Write that auto-fixes with ESLint, so lint errors are fixed automatically. Both patterns apply to JavaScript and TypeScript projects.